An error on a request that pairs `claude-opus-4-8` with `speed: "fast"` does not mean that Claude Opus 4.8 is gone. The model remains available, so an application that needs it should drop the `speed` field from those requests. An application that cares more about the speed setting should leave it in place and move to Claude Opus 5.5. The cause is the November 30, 2026 removal of fast mode for Claude Opus 4.8.